Federation rules link an identity to a Claude service account. For one Idira Secure Workload Access (SWA) workload, `match` holds the full SPIFFE ID as `subject_prefix` plus the Anthropic `audience`, and `target` names the service account the workload acts as. This example also sets a name, issuer, workspace, scope and token lifetime:

```json
{
  "name": "swa-prod-my-service-account",
  "issuer_id": "fdis_...",
  "match": {
    "subject_prefix": "spiffe://prod.example.com/k8s-nodegroup/ns/my-namespace/sa/my-service-account",
    "audience": "https://api.anthropic.com"
  },
  "target": {
    "type": "service_account",
    "service_account_id": "svac_..."
  },
  "workspace_id": "wrkspc_...",
  "oauth_scope": "workspace:developer",
  "token_lifetime_seconds": 600
}
```